**`mcp.NewServer` (MCP Go SDK)**

`mcp.NewServer` creates a Model Context Protocol (MCP) server in the MCP Go SDK, whose package path is `github.com/modelcontextprotocol/go-sdk/mcp`. Its first argument is a pointer to `mcp.Implementation`, a struct whose `Name` and `Version` fields set the server's name and version. The tutorial weather server passes `nil` as the second argument and makes this call at the start of `main`, before adding tools.

```go
server := mcp.NewServer(&mcp.Implementation{
	Name:    "weather",
	Version: "1.0.0",
}, nil)
```